Two engineers at a weather analytics startup split their reading: one takes Claude Fable 5.2 and the other takes Claude Mythos 5.2. Each sets out to find Anthropic's long-form material on the assigned model, and they are surprised to arrive at the same link.

Neither of them made a mistake. Anthropic documents Claude Fable 5.2 and Claude Mythos 5.2 together, in a single system card, which is the name for the detailed documentation of a Claude model. It is titled Claude Fable 5.2 and Mythos 5.2 System Card and is found at https://www.anthropic.com/document/claude-fable-5-2-mythos-5-2-system-card. The Model cards page of the Claude Platform documentation (https://platform.claude.com/docs/en/resources/overview) lists it as one entry, so the two engineers read one document between them.